A developer of a screenwriting assistant uploads drafts with a 24-hour lifetime and is writing help text for the app. His first wording says each draft is permanently erased the moment the day is up.

That overstates what expiration in the Files API on Claude Platform does. It is a lifecycle feature and does not guarantee deletion at that instant. After the `expires_at` timestamp passes, the content can no longer be retrieved through the API, and it is released from the storage quota. The underlying content may still be retained for a limited period for safety review before permanent deletion, and metadata remains visible for up to 30 days.

Accurate help text would say the draft becomes unavailable after 24 hours. When a writer wants one removed before its scheduled expiration, the app calls `DELETE /v1/files/{file_id}`.